**Q: Checking my understanding: the Claude for Healthcare fraud-detection skill keeps its data outside the plugin folder, and I can move it elsewhere?**

Correct on both counts. All fetched data and run output land under `~/.claude/data/healthcare/fraud-detection/`, and never under the path where the plugin is installed.

To relocate it, set the `$CLAUDE_HEALTHCARE_DATA` environment variable, which overrides the parent directory. The skill's quickstart keeps any value already set and otherwise falls back to the default:

```bash
export CLAUDE_HEALTHCARE_DATA="${CLAUDE_HEALTHCARE_DATA:-$HOME/.claude/data/healthcare}"
```

The `fraud-detection/` directory, with its `data-cache/` and `out/` subdirectories, sits beneath whichever parent is in effect.